While debugging a library catalog bot, a developer wants her console to show why Claude chose to look up a particular record. She logs the tool calls, but she also wants readable reasoning printed above each one.

On the Claude API, that reasoning arrives in thinking blocks, which are content blocks of type `"thinking"`. Setting `display` to `"summarized"` inside the `thinking` parameter gives those blocks text to print. This Python example uses adaptive thinking with claude-opus-5-6:

```python
response = client.messages.create(
    model="claude-opus-5-6",
    max_tokens=16000,
    thinking={"type": "adaptive", "display": "summarized"},
    tools=[get_record],
    messages=messages,
)
for block in response.content:
    if block.type == "thinking" and block.thinking:
        print(f"[thinking] {block.thinking}")
```

In this code `get_record` is her lookup tool's definition and `messages` is the conversation. The text lives in `block.thinking`, and `display` sits beside `type` in the same dictionary.